**Why a Zoom RTMS stream drops at random**

Only 1 connection is allowed per Zoom RTMS stream, so a newer connection to the same stream displaces the earlier one. A duplicate connection can come from Zoom's own retry: if an app's webhook endpoint is slow to reply, Zoom treats the call as a failure and sends it again, and the retry opens another connection. This chain of events is ranked as the #1 cause of random disconnects by the RTMS webhooks reference, a file in the Zoom plugin that is published at `partner-built/zoom-plugin` in Anthropic's knowledge-work-plugins repository.